A solutions consultant used to writing punchy prospect emails has to draft the front page of a formal offer to a large customer, and he is unsure how much to change his register. The Brand Voice plugin, a Tribe AI plugin for Claude Cowork, rates tone on three scales in before-after-examples.md, and its enterprise proposal executive summary example gives settings for this format.

Formality is high, meaning structured, precise language. Energy is medium, described as measured confidence and not hype. Technical depth is high, which the annotation ties to specific features (buying signals, tech stack analysis) and ROI math. The same file sets cold outreach at medium formality, high energy and low technical depth, so the consultant would raise formality, lower energy and add feature and ROI detail. The example describes a fictional B2B SaaS company, so its numbers need replacing with his own.